# Questions and Answers on Hookify Rule Frontmatter

**Where is the rule syntax documented?**
It is described in writing-hookify-rules, a skill at version 0.1.0 inside the hookify plugin, which is published in Anthropic's claude-plugins-official repository on GitHub.

**When is that skill meant to be used?**
Its description names four requests: "create a hookify rule", "write a hook rule", "configure hookify" and "add a hookify rule". It also applies when a user needs guidance on hookify rule syntax and patterns.

**What does a minimal rule contain?**
A basic rule has YAML frontmatter with four lines, followed by a markdown message body:

```markdown
---
name: rule-identifier
enabled: true
event: bash|file|stop|prompt|all
pattern: regex-pattern-here
---

Message to show Claude when this rule triggers.
```

**Which fields can be left out?**
The skill marks `action` as optional. It marks `name`, `enabled` and `event` as required.

**Should the `event` line list all five names?**
No. The template shows the choices, and a rule takes one value:

| Value | Triggers on |
|---|---|
| `bash` | Bash tool commands |
| `file` | Edit, Write and MultiEdit tools |
| `stop` | The agent wanting to stop |
| `prompt` | The user submitting a prompt |
| `all` | All events |

**Does a rule have to be deleted to silence it?**
No. Setting the boolean `enabled` to `false` disables the rule so that it won't trigger, and the file stays in place. Changing the value to `true` makes the rule active again.